**Q: Which field of a Managed Agents custom tool definition takes the API key?**

None of them. In the Claude Managed Agents pattern for keeping secrets host-side, the agent template declares the tool without any credentials. In TypeScript, a tool for Linear's GraphQL API looks like this:

```ts
tools: [{ type: 'custom', name: 'linear_graphql', input_schema: { /* query, vars */ } }]
```

The declaration gives a `type`, a `name` and an `input_schema` describing the inputs, here a query and its variables. The key lives only in your orchestrator, the process reading the session's SSE stream. When the agent emits an allowed `agent.custom_tool_use` for `linear_graphql`, the orchestrator performs the request with its own key and returns a `user.custom_tool_result`, so the container never sees the secret.